With no location or revision given, Claude Managed Agents (beta) clones a repository's default branch into a folder named after the repository: `https://github.com/org/repo` ends up at `/workspace/repo`. The general pattern is `/workspace/<repo-name>`. To put the clone in another directory under `/workspace`, set `mount_path` on the `github_repository` resource (`mountPath` in Java and PHP, `MountPath` in C# and Go). To change the revision, set `checkout`.